Mutable list endpoints are one of the session-bound behaviors described in SEP-2567, a Model Context Protocol (MCP) proposal created on 2026-03-11. Under session-based MCP, `tools/list`, `resources/list` and `prompts/list` were legally allowed to return different results over the lifetime of a session. The proposal's example is a database server with a `connect_database` tool: after that tool was called, `query` and `list_tables` could appear in subsequent `tools/list` results.